**Q: What is `BetaClaudeTagBundleTargetCreate`? One shape or several?**

It is a union of two types in the Claude Tag Bundle Targets API, which belongs to the Claude platform's beta organization API. A value is one or the other:

```
BetaClaudeTagBundleTargetCreate = BetaClaudeTagSlackChannelBundleTargetCreate or BetaClaudeTagSlackWorkspaceBundleTargetCreate
```

The two names match the two kinds of place that a Claude Tag Bundle can be attached to, a Slack channel and a Slack workspace. `BetaClaudeTagSlackChannelBundleTargetCreate` is the channel variant, and `BetaClaudeTagSlackWorkspaceBundleTargetCreate` is the workspace variant. A Bundle Target is the record of such an attachment, and Bundles are attached with `POST /v1/organizations/claude_tag/bundles/{bundle_id}/targets`.